Auto mode in Claude Desktop on 3P with Amazon Bedrock behaves in one of two ways after Claude Code's built-in safety check ends on February 16, 2027. That built-in check reviews actions when the model provider doesn't. Once it is gone, sessions that receive the provider's review work as before. An action that needs a review and receives none either waits for a user's approval or doesn't run.